To avoid wasting a paid reply, the developer of a concert venue's booking assistant wrote a rescue routine. It closes dangling braces in broken JSON and goes ahead with whatever `reserve_room` call is visible.

That routine is unsafe for one outcome of structured outputs, the Claude API feature that holds replies (`output_config.format`) and tool inputs (`strict: true`) to schemas. On Claude Opus 5.6 and Claude Sonnet 5.6, a billed 200 response with `stop_reason: "schema_enforcement_failed"` means the output never matched the schema, and the whole response has to be discarded. Its `content` can be empty, its JSON can be cut short, and tool calls inside it must not run.

```typescript
if (response.stop_reason === "schema_enforcement_failed") {
  return null; // parse nothing, run no tool calls
}
```

With this TypeScript guard in place, the assistant can send the request again, which can succeed.